**Finding output files that a self-hosted server failed to save**

If a file that an agent wrote under `/mnt/session/outputs` couldn't be stored by a self-hosted Claude Managed Agents server, the session's events report it. Checking them is the middle step in collecting outputs with the preview Files API, between the sync wait and the download. Send both the Managed Agents beta and the self-hosted files beta, and filter on the type `session.error`, as in this Python SDK call:

```python
events = client.beta.sessions.events.list(
    session_id,
    types=["session.error"],
    betas=["managed-agents-2026-04-01", "self-hosted-files-2026-12-09"],
)
```